The `sigalg` value is one of the things to read in the HTTPS check for the Claude Desktop older-servers change, which has steps for Claude for Government and Claude Desktop on third-party (3P):

```bash
openssl s_client -connect git.example.com:443 \
  -cipher ECDHE+AESGCM -groups P-256:P-384:P-521 \
  </dev/null 2>&1 | grep -E 'Cipher is|sigalg'
```

If the value starts with `dsa` or `DSA`, get a certificate from a certificate authority that signs with ECDSA or RSA, then run the check again. When the output also shows `Cipher is (NONE)`, handle that result first, because the first matching result applies.